Questions about authenticating with Sentry, making API calls, or viewing organizations, projects, events or issues are the ones that a particular Claude marketplace skill is meant for, according to its own description. That skill is `sentry-cli`, a guide to interacting with Sentry from the command line, and it is included in the Sentry CLI plugin.